**Q: Quick check: does Claude's effort parameter work on every model, and is it covered by zero data retention?**

It works on select models, not all of them. Supported ones include Claude Opus 5.6, Claude Sonnet 5.6 and Claude Haiku 5.5 on the Claude API, and the list varies by platform.

On data handling, the effort parameter, which controls how many tokens Claude spends on a response, is eligible for zero data retention (ZDR) and for HIPAA readiness. One caveat attaches to ZDR: restrictions apply to Covered Models, so confirm whether the model you use falls into that group.